For Claude citations, the HIPAA status and the zero data retention (ZDR) status differ by one qualifier. HIPAA is listed simply as Eligible. ZDR is listed as "Eligible (restrictions apply to Covered Models)". Both statuses describe the same feature, which returns the exact document passages behind Claude's claims, and both name `/v1/messages`, the Messages API endpoint, as the applicable endpoint.